**Telling apart same-named plugin agents when launching Claude Code**

When more than one plugin supplies an agent called `security-reviewer`, Claude Code needs to know which one should run the session. Prefix the plugin name to disambiguate, and add the subfolder if the plugin keeps the agent in one under its `agents/` directory:

```bash
claude --agent my-plugin:security-reviewer
claude --agent my-plugin:review:security
```

Without such a clash, the bare name is enough, as in `claude --agent security-reviewer`. The prefixed form is called the scoped name.